To reach chats, files, projects, users, organization metadata, organization settings, the Activity Feed, or sessions from apps like Claude Code and Cowork through the Compliance API, an organization uses a key created at `claude.ai/admin-settings/api-access` (in claude.ai, **Organization settings**, then **API**). That credential is the Compliance Access Key, which begins with `sk-ant-api01-`. All endpoints accept it, with one exception: parts of the Safety Cases API.